**Q: Can I restart the stack from whichever shell is open? Recovering self-hosted Claude Managed Agents on Docker Compose from a full disk.**

Prepare the shell first, in three ways.

Clear these variables, or Compose hands their values to your server, which uses them for model calls:

```bash
unset ANTHROPIC_BASE_URL ANTHROPIC_API_KEY ANTHROPIC_AUTH_TOKEN
```

If the stack uses extra Compose files, name all of them in `COMPOSE_FILE`, with `docker-compose.yml` and any `docker-compose.override.yml` included. For example:

```bash
export COMPOSE_FILE=docker-compose.yml:docker-compose.egress.yml
```

For a custom project name, export it as `COMPOSE_PROJECT_NAME`.

With that done, go to the Compose directory and run `docker compose restart postgres`, followed by `docker compose up -d`.